For months, a marketing manager kept his house style rules in `~/.claude/CLAUDE.md` and relied on them in every Cowork task. After an update, drafts come back without the style he specified.

His organization's third-party (3P) deployment lists the home folder in `allowedWorkspaceFolders`. Claude Desktop v18.19841.1 (2026-12-01) changed Cowork and Chat for this case: where `allowedWorkspaceFolders` lists the home folder or a folder above it, `~/.claude/CLAUDE.md` and `~/.claude/rules` don't load.

The place for his rules is Global instructions in Settings, which holds instructions for all Cowork tasks. He copies the text from the file, along with anything he kept in `~/.claude/rules`, into Global instructions.